**`always_allow`: the default policy of a Managed Agents custom tool**

`always_allow` is the `permission_policy` that a custom tool (a tool that your application runs) has by default in Claude Managed Agents. Two other values exist, `always_ask` and `auto`. Each custom tool carries its own policy, written in the tool definition beside `input_schema`. This definition replaces the default with `auto`:

```json
{
  "type": "custom",
  "name": "get_weather",
  "description": "Fetch current weather for a city.",
  "input_schema": {
    "type": "object",
    "properties": { "city": { "type": "string" } },
    "required": ["city"]
  },
  "permission_policy": { "type": "auto" }
}
```